The owner of a bridal alterations shop writes briskly, and her clients know it. She worries that drafted emails will sound like a stranger, especially since she has never recorded how she writes.

The inbox-manager skill in Anthropic's Small Business plugin addresses this in its reply-drafting reference. Before drafting, Claude is told to read the shared voice profile, the record of the owner's voice that the plugin's skills share. The reasoning is that every draft goes out under the owner's name, and voice drift between skills is what owners notice fastest.

When no profile exists, as in her case, Claude is to write plainly in a neutral register and say that the profile is missing. It is told not to guess a personality, because a guessed voice produces exactly the generic copy the owner is trying to escape.